Anthropic's guide "Best practices for computer and browser use with Claude" (May 13, 2026) says that click accuracy degrades as targets get smaller. For the Claude 4.6 family and Opus 4.7, large and medium UI elements such as buttons, input fields and standard menu items are reliable across all resolutions within the safe zone. The guide places the challenge in small and tiny targets: checkboxes, system tray icons, dropdown arrows, small toggle switches and tree view expand/collapse buttons.